Stranded at a dead charger with 4 percent battery, a driver sends an electric-vehicle charging network a message that is mostly outrage. The developer wants such tickets sorted purely by what the driver needs and asks what wording to put in the prompt for `claude-haiku-5-5`.

Claude might focus on a dissatisfied customer's emotion over the underlying problem when it routes tickets, so the prompt should give directions about sentiment. A sample instruction keeps the focus on intent, shown here with the Claude API's Python SDK:

```python
prompt = f"""You will be acting as a customer support ticket classification system.
Ignore all customer emotions. Focus only on analyzing the intent of the customer's request and what information the customer might be asking for.

Ticket: {ticket_contents}"""

message = client.messages.create(
    model="claude-haiku-5-5",
    max_tokens=2048,
    output_config={"effort": "low"},
    messages=[{"role": "user", "content": prompt}],
)
```

Here `client` is `anthropic.Anthropic()` and `ticket_contents` holds the driver's message. The category list goes in the same prompt.